**Deleting stale material by hand**

A DevOps troubleshooting agent built on the Claude API collects more and more material during a long investigation. Its developer wrote a function that deletes older content from the conversation before each request, and tuning that function has become a chore.

Context editing on the Claude API does this kind of work: it clears content from the context based on thresholds. The developer configures those thresholds, and there is also a minimum-to-clear setting to choose. Context editing affects the prompt cache, so if the agent relies on caching, he should read about that effect before picking values.

He also needs to confirm that what gets cleared matches what his function removed. The thresholds, the cleared content, the minimum-to-clear setting and the cache effect are explained at `https://platform.claude.com/docs/en/build-with-claude/context-editing.md`.